**Q: Can we have old Claude Tag sessions cleaned up automatically instead of keeping them forever? And could we leave one important channel out of it?**

Automatic cleanup is available on the Enterprise plan, but you can't leave a channel out. The setting is called **Retention period for Claude Tag sessions**. It deletes Claude Tag's thread, channel, and direct message sessions in Slack after a period without activity, and you choose that period anywhere from 30 to 36,500 days. No channel or person can be exempted.

Check the number carefully before you save it. The setting also applies to sessions that are already past the period, so existing inactive sessions become eligible for deletion too. A deleted session can't be recovered, and the people who worked in it aren't notified.